A chief engineer has a design review tomorrow, and only some of the candidate designs have come back from analysis. She asks whether the comparison report will guess scores for the rest.

In Anthropic's claude-for-manufacturing plugin, the report comes from the `trade-study-report` skill, which reads a variant manifest with one row per design variant. The manifest's contract gives the skill three states to distinguish, based on the optional row field `analysis_results`.

When the field is absent on every row, no analysis has been run, so the skill produces the scored comparison and clearly marks it judgment-based, not analysis-based. When results are present on some rows, it scores what is analyzed, reports the gap and never imputes a score. When results are present on all rows, it scores normally and cites each result to its source.

Her case is the second, so the contract calls for a reported gap instead of estimated scores.